Market researcher Adaeze asks Claude in Cowork to run scripts that download public reports from dozens of sites. She can't predict the domains, so adding each one to her allowed list after a failure has become tedious.

The widest network setting fits her case. On an individual plan she goes to **Settings > Capabilities**, makes sure **Use the internet while making files** is on, clicks **Manage** next to **Allowed websites**, and sets **Which sites to allow** to **Any website**. The Free plan doesn't show **Allowed websites**. On Team and Enterprise plans, an admin makes the matching choice in **Organization settings > Capabilities** by setting **Domain allowlist** to **All domains**.

Cowork's shell commands can then reach any host, with one exception: that doesn't hold if the organization applied the HIPAA configuration. This level also lifts the upload block on GitHub and the download-only package registries.